**`tools.agent_toolset_20260401.configs`**

`configs` is the list of per-tool configuration overrides inside the `agent_toolset_20260401` block of the `anthropic_beta_agent` resource, part of the Anthropic Terraform provider. It accepts optional blocks for eight tools: `bash`, `edit`, `glob`, `grep`, `read`, `web_fetch`, `web_search` and `write`. The example overrides two of them and leaves the other six without an override.

```terraform
tools = [{
  agent_toolset_20260401 = {
    configs = [
      { bash = { enabled = false } },
      { grep = {} },
    ]
  }
}]
```